**User profile IDs aren't on our requests yet. Are we blocked from getting the ZDR terms?**

You aren't blocked. Offering zero data retention (ZDR) on Claude to your end customers (your own customers) has three prerequisites:

1. An organization for end-customer traffic. Your company's own usage may need a separate organization, so check that.
2. A user profile ID on requests for the end customers you offer ZDR to. You get there by creating user profiles and attributing requests to them, then checking your traffic.
3. An admin who can accept the terms.

The terms can be obtained before the first two items are finished. All three are still needed to offer ZDR, so the user profile work has to be completed.